# Worked Example: Reading an `APIKey` Object

A call to Retrieve API Key in Anthropic's Admin API (`GET /v1/organizations/api_keys/{api_key_id}`) returns an `APIKey` object. Here is the example 200 response:

```json
{
  "id": "apikey_01BcDeFgHjKmNpQrStUvWxYz",
  "created_at": "2024-10-30T23:58:27.427722Z",
  "created_by": {
    "id": "user_01WxYzAbCdEfGhJkMnPqRsTu",
    "type": "user"
  },
  "expires_at": "2024-10-30T23:58:27.427722Z",
  "key_type": "user",
  "name": "Developer Key",
  "partial_key_hint": "sk-ant-api03-R2D...igAA",
  "principal": {
    "type": "user_actor",
    "user_id": "user_01WxYzAbCdEfGhJkMnPqRsTu"
  },
  "scope": {
    "type": "workspace",
    "workspace_id": "wrkspc_01AbCdEfGhJkLmNpQrStUvWx"
  },
  "status": "active",
  "type": "api_key"
}
```

Eleven top-level fields appear. Eight of them hold strings and three hold nested objects.

Among the strings, `id` carries an `apikey_` prefix, and the top-level `type` labels the object as `api_key`. This particular key is called `Developer Key`, has a `key_type` of `user`, and shows a `status` of `active`. Both `created_at` and `expires_at` are timestamps written as strings, here `2024-10-30T23:58:27.427722Z`.

Each of the three nested objects has a `type` of its own, paired with one identifier:

- `created_by` pairs `"type": "user"` with a field named `id`.
- `principal` pairs `"type": "user_actor"` with a field named `user_id`.
- `scope` pairs `"type": "workspace"` with a field named `workspace_id`.

The identifier field is named differently in each object. In this example the value `user_01WxYzAbCdEfGhJkMnPqRsTu` occurs twice, once at `created_by.id` and once at `principal.user_id`, while the workspace value `wrkspc_01AbCdEfGhJkLmNpQrStUvWx` is found at `scope.workspace_id`.